**Q: My Windows app has authenticated with the Zoom Meeting SDK. Am I right that I still shouldn't grab the audio controller until I'm actually in the meeting?**

That's right. The Windows authentication guide in the Zoom plugin for Claude (in Anthropic's knowledge-work-plugins repository) places controller use at the very end of its sequence. Once the `onAuthenticationReturn` callback has arrived, the app calls `CreateMeetingService`, then joins or starts the meeting, then waits for the `MEETING_STATUS_INMEETING` callback. Only at that point does the guide say it is "NOW safe to use controllers", naming `GetMeetingAudioController` as an example. Successful authentication alone is not the signal, and neither is having asked to join or start. The in-meeting status is the event to wait for.